**Briefing: multiagent orchestration in Claude Managed Agents**

On May 6, 2026, Anthropic's Claude changelog announced that two features of Claude Managed Agents had entered public beta: multiagent orchestration and outcomes. Anthropic described them as two ways to take on bigger jobs. The entry applies to API accounts, and both features use the standard beta header:

```
managed-agents-2026-04-01
```

This briefing concentrates on multiagent orchestration, which means running one job across several agents arranged in two roles.

**The lead agent.** One agent takes the whole job, breaks it into pieces and delegates each piece to a specialist.

**The specialists.** Every specialist agent has its own model, its own prompt and its own tools. The specialists work in parallel, and they do so on a shared filesystem.

**Visibility.** With several agents active on the same filesystem, a developer may want to know where a given piece of work came from. The Claude Console lets the developer trace which agent did what.

**Notification.** The same changelog entry states that webhooks are supported too. The pattern it describes involves the second feature, outcomes, in which the developer writes a rubric for what success looks like. A developer can define an outcome, let the agent run, and get notified once it is done.

As of the May 6, 2026 announcement, multiagent orchestration was a public beta feature, as was outcomes.